**Why can Claude Code talk to my MCP server on localhost without me hosting anything?**

Claude Code, Anthropic's command-line coding tool, runs on your machine, and so does your server. An MCP server is a program that gives Claude tools it can call, and when both programs share one computer, an address like `http://localhost:3000/mcp` is reachable from Claude Code. You register it with the HTTP transport:

```bash
claude mcp add --transport http quickstart http://localhost:3000/mcp
```

Keep the server process running while you use it. This arrangement depends on the shared machine. A connector added by URL on claude.ai, in the Claude desktop and mobile apps, or in Cowork is reached from Anthropic's infrastructure over the internet, and a `localhost` address doesn't work there.